Fatima's coding tool shows a dialog whenever a Model Context Protocol (MCP) server asks the user a question directly. For questions that arrive in the middle of a background job, she is tempted to skip the dialog and fill in defaults so the job keeps moving.

The MCP Tasks Extension (SEP-2663, created 2026-04-27, Final) does not allow separate handling. A task, meaning an asynchronously processed `tools/call`, surfaces its server-to-client requests in the `inputRequests` field when its status is `input_required`. Clients MUST treat each entry as they would the equivalent standalone server-to-client request. An elicitation surfaced through `inputRequests`, for example, is subject to the same trust model and user-facing behavior as a direct `elicitation/create` request.

Fatima routes those entries to her existing dialog and returns the answers with `tasks/update`. SEP-2663 preserves the accepted design, and the current MCP specification carries the authoritative requirements.